**A first curl request for a session's threads**

*Total beginner here. I have an Anthropic API key and a Managed Agents session. Could someone show me the whole command for listing its threads so I can paste it into a terminal?*

This command calls List Session Threads, a Managed Agents beta endpoint, directly on the Claude API:

```bash
curl https://api.anthropic.com/v1/sessions/$SESSION_ID/threads \
    -H 'anthropic-version: 2026-10-21' \
    -H 'anthropic-beta: managed-agents-2026-04-01' \
    -H "Authorization: Bearer $ANTHROPIC_API_KEY"
```

Set two shell variables first: `SESSION_ID` for your session's ID and `ANTHROPIC_API_KEY` for your key. The key travels as a bearer token in the `Authorization` header, and that header uses double quotes so that the shell fills in the variable. A successful call returns status 200 and JSON with a `data` array of threads and a `next_page` cursor. Claude Platform on AWS and Google Cloud use different URLs and authentication.